Subject lines are only a few words long, so an email-newsletter tool gave Claude Haiku 5.5 a tiny output allowance. Results keep getting cut off.

Claude Haiku 5.5 thinks by default, and that thinking counts toward `max_tokens`, so the limit has to leave room beyond the visible text. For less thinking, lower the effort level with `output_config.effort`. To turn thinking off, send the disabled type, which Haiku 5.5 accepts at `high` effort or below. A Python example:

```python
response = client.messages.create(
    model="claude-haiku-5-5",
    max_tokens=4096,
    thinking={"type": "disabled"},
    messages=[{"role": "user", "content": "Subject line for our spring plant sale"}],
    output_config={"effort": "low"},
)
```

The trade-off is flexibility: with thinking disabled, a per-message `output_config.effort` at a different level returns a 400 error. Varying effort turn by turn needs adaptive thinking.